**iTerm2's Notification Center Alerts for Claude Code**

**Notification Center Alerts** is the iTerm2 checkbox that, together with one filter option, lets Claude Code's desktop notifications appear. Claude Code sends a desktop notification to iTerm2 by default when it detects that terminal, but iTerm2 shows it only after forwarding is enabled. The steps are:

1. In iTerm2, go to **Settings > Profiles > Terminal**.
2. Check the **Notification Center Alerts** box.
3. Click the **Filter Alerts** button and enable **Send escape sequence-generated alerts**.